`high` applies to one model and `medium` to three others when a request states no effort. Claude Opus 5 starts at `high`, while Claude Opus 5.5, Claude Opus 5.6 and Claude Sonnet 5.6 start at `medium`. A PHP application that swaps Opus 5 for any of those three therefore runs at a lower default effort level unless it sets effort through the Anthropic PHP SDK's `outputConfig:` argument.